**If I message Claude Tag privately in Slack, it's still using the same service accounts as in channels, right?**

Not if you have connected a Claude account. One-to-one DMs to Claude Tag from members who have connected a Claude account run on that member's own claude.ai account. The service accounts apply in channels, where Claude acts under its own identity and its actions in connected tools are attributable to those accounts. So the same request can run under a different identity depending on where you send it: Claude's service accounts in a channel, your claude.ai account in a one-to-one DM. This rule depends on having a Claude account connected; DMs from members who haven't connected one are a separate case.